**Removing a ClaudeTag Slack channel with the Go SDK: what's the signature and the exact return type name?**

The Anthropic Go SDK method is `Delete` on the beta service `client.Beta.Organization.ClaudeTag.SlackChannels`. Pass a context, the string `id`, and a `body` of type `anthropic.BetaOrganizationClaudeTagSlackChannelDeleteParams`.

```go
var body anthropic.BetaOrganizationClaudeTagSlackChannelDeleteParams
deleted, err := client.Beta.Organization.ClaudeTag.SlackChannels.Delete(ctx, id, body)
```

This sends DELETE /v1/organizations/claude_tag/slack_channels/{id} and returns `*anthropic.BetaClaudeTagDeletedSlackChannel` along with an `error`. Check the word order if you type the name by hand: `Deleted` comes after `ClaudeTag` and before `SlackChannel`. It is a different type from `*anthropic.BetaClaudeTagSlackChannel`, which `New`, `Get` and `Update` on the same service return.